**Q: Hi! Still learning Claude Managed Agents. When my agent delegates to a subagent, can I watch what it's doing, and who decides the next step?**

You can watch it. Every subagent does its work in its own session thread, and you can list those threads and stream them.

The next step belongs to the delegating agent: it reads the subagent's report and determines what happens from there. One option it has is to go back to the same subagent. The thread remains available until you archive it, so the agent can send follow-up messages, for example to ask for a revision.

Subagents are part of multiagent orchestration in Claude Managed Agents, which is in beta (header `managed-agents-2026-04-01`).